Each variant row on an extra hillclimb results page summarizes one version of a Claude app scored during an eval hillclimb, the process of improving the app round by round. The row gives a one-line description of the change, the held-out (test-split) score with its interval, and the train score. It also carries the guardrail and cost columns of the hillclimb status table. The best variant is marked. The page itself is static HTML, built beyond `report.html`.